**I'm packaging a nightly job into a container, and it calls the Claude API through the `ant` CLI. Should I run `ant auth login` while building the image so the job is already signed in?**

No. `ant auth login` is an interactive flow, in which a person signs in and receives a short-lived token, and it is intended for development on your own machine. A container running a nightly job is a non-interactive workload, in the same group as servers and CI jobs. For all of those, authenticate to the Claude API with Workload Identity Federation. The `ant` CLI checks the Workload Identity Federation environment variables as part of its normal credential order, although `ANTHROPIC_API_KEY`, `ANTHROPIC_AUTH_TOKEN` and a profile named by `--profile` or `ANTHROPIC_PROFILE` come before them.